Starting an automatic tool-use loop with Claude takes four arguments: a `model`, a `max_tokens` value, the `messages`, and a `tools` list holding the helper-defined tools themselves. The method name follows each language's casing, under the same beta namespace. It is `client.beta.messages.toolRunner({...})` in the Anthropic TypeScript SDK and `client.beta.messages.tool_runner(...)` in the Python SDK. In this TypeScript call to the beta tool runner, `calculateSumTool` was created with `betaTool()`.

```typescript
const finalMessage = await client.beta.messages.toolRunner({
  model: "claude-opus-5-6",
  max_tokens: 1024,
  tools: [calculateSumTool],
  messages: [{ role: "user", content: "What's 15 + 27?" }]
});
```